**Which hostname goes in `sshHostAllowlist` for machines our script creates?**

*We restrict Claude Desktop SSH sessions to approved hosts and are adding an `sshHostCommands` entry. Is the printed name the one to allow?*

Look up the resolved name. When `sshHostAllowlist`, the key that limits SSH sessions to approved hosts, is set, it needs a pattern covering the hostname of every machine your command creates. On a user's computer, run this with a host that the command prints:

```bash
ssh -G <host>
```

The `hostname` line of the output is what your pattern must match. Claude Desktop versions before v18.35363.0 need one more pattern, matching the host as your command prints it, with any `user@` prefix left off.